An engineer on a ticket-tracking MCP App for Claude added a `keySource` variable (`"server"` or `"client"`) so that widget copies electing the newest instance never compare a server timestamp with a fallback `Date.now()`. Siblings, however, read the field as missing, because the value never leaves the iframe.

`keySource` has to travel in the `BroadcastChannel` payload, in both `announce()` and the `born` reply to a sibling's `hello`. It also belongs in the value type of the `peers` Map, which stores siblings' keys. In TypeScript:

```ts
type KeySource = "server" | "client";
const peers = new Map<string, { orderKey: number; seq?: number; instanceId: string; keySource: KeySource }>();

function announce() {
  channel.postMessage({ type: "hello", instanceId, orderKey, seq, keySource });
  channel.postMessage({ type: "born", instanceId, orderKey, seq, keySource });
}

// Inside channel.onmessage:
if (msg.type === "hello") {
  channel.postMessage({ type: "born", instanceId, orderKey, seq, keySource });
}
```

With all three places updated, each sibling instance can read where another's key came from.